**Are the unified counts defined like the regular chat and Cowork counts?**

*`chat_cowork_unified_metrics`: same definitions as the other metrics, or different?*

Same definitions. In Get Skill Usage (`GET /v1/organizations/analytics/skills`, Claude Enterprise, `read:analytics` key), this object covers activity recorded while members had Chat and Cowork unified, which is Cowork's features inside claude.ai chat, turned on.

Its `chat.distinct_conversation_skill_used_count` is the same measure as the field of that name in `chat_metrics`: distinct conversations in which the skill was used. Its `sessions.distinct_session_skill_used_count` matches the one in `cowork_metrics`: distinct Cowork sessions using the skill. Both are approximate in date-range mode, with typical error under 2%, and null where a distinct count cannot be computed. The whole object is omitted where Chat and Cowork unified is not available.